**An unlink call with nothing to unlink**

For some older accounts, a bike-shop repair assistant has a blank where the connection ID should be. Its code omits empty fields, and those unlink calls come back as HTTP 400.

The revocation endpoint of Claude Platform OAuth (beta), `https://auth.claude.com/v1/oauth/revoke`, needs client authentication plus exactly one of `token`, `connection_id` (an `ocon_` ID), and `user_profile_id` (a `uprof_` ID). It returns `invalid_request` when none is present, when more than one is present, when an ID is malformed, or when a credential appears in the URL query string. For the older accounts, the app can send `user_profile_id` alone in the request body, which ends all of the app's connections on that profile.

If the error is `unauthorized_client`, the app isn't set up for this request. The developer should contact Anthropic support, or their Anthropic account team if they have one.